**Q: My hand-written YUV-to-RGB loop for the Zoom Video SDK on Linux works, but is there a better way to do the conversion?**

Yes. The Zoom plugin's Video SDK Linux guide (`raw-data-vs-canvas.md` in Anthropic's knowledge-work-plugins repository) recommends libyuv as the optimized route for turning YUV420 frames into RGB. YUV420 is the format in which the SDK delivers raw video, as separate Y, U and V planes, and most UI frameworks expect RGB or RGBA instead. Install the development package first:

```bash
sudo apt install -y libyuv-dev
```

Then include the conversion header in the file that does the work:

```cpp
#include <libyuv/convert.h>
```

The guide's performance table rates manual CPU conversion as the slowest method and libyuv (SIMD) as fast, with both listed as simple.